**The Gap Between Finding and Fixing Vulnerabilities**

According to the Cogent case study on claude.com, large enterprise security teams are generally effective at discovering vulnerabilities, since scanners can surface thousands of findings daily. The difficulty starts afterward. For each finding, a team has to determine whether it matters, who owns the fix, and what the exact remediation steps are.

Answering those questions means pulling data from scanners, endpoint detection tools, asset inventories, threat intelligence feeds and configuration databases, then synthesizing it by hand. The case study calls this work slow and often inconsistent, and notes that high-severity vulnerabilities can sit open for days or weeks.

Geng Sng, Cogent's CTO, set this delay against the speed of attackers: "AI has shifted the balance of power in cybersecurity. Attackers now automate most of the attack lifecycle, compressing what once took weeks into hours. Meanwhile, defenders still rely on fragmented tools and manual coordination."

Cogent works on the fixing side of this gap. It is an applied AI lab, a cybersecurity startup in North America, that uses the Claude Platform to build agents that automate critical security tasks for Fortune 1000 enterprises. Many security tools concentrate on finding vulnerabilities, whereas Cogent concentrates on fixing them across the full vulnerability lifecycle.

The case study breaks a fix into three things that must go right in sequence:

1. Understanding what is actually exploitable.
2. Deciding which issues deserve immediate attention.
3. Resolving them.

Most security teams do all three manually. Cogent automates the chain by building the end-to-end remediation stack and then embedding Claude as the reasoning layer at each step, covering investigation, prioritization and remediation.